**Two things called "chat"**

While designing team access, an admin named Yusuf reasons that his organization has no "Chat + Claude Code" seats, so the chat toggle in his new roles must be irrelevant. He plans to leave it off.

That would cut his members off from chat, because the two terms in Claude Enterprise refer to separate things. "Chat + Claude Code" is the name of a seat type, and it belongs to legacy dual-seat Enterprise plans. The "chat" capability is a setting within custom roles. It controls chat access for every member whose role is set to "Custom", on any plan, dual-seat or otherwise.

Yusuf should grant the chat capability in a custom role for each group of "Custom" members who are meant to chat with Claude.